`binder-gauntlet` is a skill for designing and checking de novo miniprotein binders, meaning small proteins designed from scratch to bind a target. Anthropic publishes it in `anthropics/life-sciences`, a GitHub marketplace of life sciences skills for Claude Code, where a skill is a domain-specific workflow that extends Claude's expertise. The skill adds validation and developability checks, and those checks steer which designs are selected while the run is under way. Its guide begins with one target domain that has a public structure and ends with a shortlist of binder designs ready for design review.